**What a verifier is worth on Claude Platform**

Suppose a pipeline can tell automatically whether each result passed. That ability lets it start cheap and escalate only where needed. One option is to send every task at `low` effort and repeat just the failed ones at `high`, which matched the pass rate of an all-`high` run at roughly 40% lower cost in Anthropic's internal tests (directional, not guaranteed). The other option, for large volumes of such work, is to make Claude Haiku 5.5 the first model tried.